**Default model on seat-based Enterprise plans as of Claude Code 2.1.251**

Users on a seat-based Enterprise subscription saw their default model in Claude Code change on August 28, 2026, when version 2.1.251 shipped. After the update, these subscriptions had the same default as other premium plans. The model that seat-based Enterprise moved to in that release was Opus 5.